**Q: Since enrollment links come from `UserProfiles.NewEnrollmentURL`, I guessed `UserProfiles.NewActionURL` for action URLs in Go. What's the real name?**

Action URLs are organized differently. The Anthropic Go SDK gives them a nested beta resource, `client.Beta.UserProfiles.ActionURLs`, with a single method called `New`. It takes a context, the user profile's ID and an `anthropic.BetaUserProfileActionURLNewParams` value, then creates an action URL for that profile through POST /v1/user_profiles/{user_profile_id}/action_urls. The path segment is plural here, unlike `enrollment_url`. A successful call returns `*anthropic.BetaUserProfileActionURL`.

```go
// actionParams is your anthropic.BetaUserProfileActionURLNewParams
actionURL, err := client.Beta.UserProfiles.ActionURLs.New(ctx, userProfileID, actionParams)
if err != nil {
	return err
}
_ = actionURL
```